**Reading a refusal's category from a beta message in Java**

To learn which category a refusal belongs to, code using the Anthropic Java SDK chains two `flatMap` calls onto the stop details of the beta message, called `message` below:

```java
message.stopDetails().flatMap(BetaStopDetails::refusal).flatMap(BetaRefusalStopDetails::category)
```

This form applies from version 3.27.0, released 2026-12-22, when beta stop details became a union. The first call narrows the `BetaStopDetails` union to its refusal type, and the second uses the accessor `BetaRefusalStopDetails::category`.